Botanical Garden is a theme in the theme-factory skill, which Anthropic publishes in its anthropics/skills GitHub repository. A skill there is a folder of instructions, scripts and resources that Claude loads dynamically for specialized tasks. The theme is defined in the file `skills/theme-factory/themes/botanical-garden.md`, which describes it as "A fresh and organic theme featuring vibrant garden-inspired colors for lively presentations."